**Q: I'm mapping network traffic. What requests does Anthropic send to our identity provider to verify tokens in Claude's Workload Identity Federation?**

That depends on the `type` in the issuer's `jwks` field, which tells Anthropic where to obtain the JWKS (the public keys for checking JWT signatures).

| `jwks.type` | What Anthropic fetches |
| --- | --- |
| `discovery` (default) | The OIDC discovery document at `<discovery_base or issuer_url>/.well-known/openid-configuration`, then the JWKS at the `jwks_uri` listed in it |
| `explicit_url` | Only the JWKS, directly from `url` |
| `inline` | Nothing, because you supply the keys |

Anthropic caches the fetched JWKS in the first two modes. Under `explicit_url` and `inline`, the `issuer_url` is only compared with the token's `iss` claim.